**What the direct path of cma-dispatcher does not need**

The direct path of Anthropic's `cma-dispatcher`, selected with `-claim-mode direct`, needs no SandboxClaim access, no warm-pool access and no TokenReview access. In this mode the dispatcher creates the Sandbox for a CMA session directly and uses no warm pool. The pod authenticates with a per-sandbox nonce rather than a projected service-account token, and the dispatcher accepts the nonce only from the address of that sandbox's own Running pod.